Pricing for Claude Fable 5.2 is double that of Claude Opus 5.5 on input and output tokens. Per million tokens, input is $8 USD against $4 USD, and output is $40 USD against $20 USD. Prompt cache reads are the exception between these two models: both charge $0.20 USD per million tokens. Cache read prices differ by model, so that figure shouldn't be assumed for others.